`anthropic.admin` is the reference to a `provider "anthropic"` block declared with `alias = "admin"`, the block that holds the organization-level credential when one configuration mixes organization and Managed Agents resources on the Claude API. With Anthropic's beta Terraform provider (`anthropics/anthropic`), every organization resource sets `provider = anthropic.admin`. The same line is also required on every organization data source, not only on resources.

```hcl
resource "anthropic_federation_issuer" "ci" {
  provider = anthropic.admin
  # other arguments: see this resource's Terraform Registry page
}
```